**Q: No redirect after our form submits in the Claude connector sign-up flow. The browser just sits on our page. Could a security header do that?**

It can. Check whether your Content Security Policy has a `form-action` directive, because that directive can block the redirect that follows a form post. If it's there, add two entries to it: `https://auth.claude.com` and the origin of Claude's `redirect_uri`. Adding only one of them leaves the fix incomplete. This applies to sign-up from your connector, where a dialog box in Claude offers **Continue with Claude** to people who add the connector. Signing in with Claude is in beta, so its endpoints, parameters, and behavior can change.